An IT administrator, Nadia, closed off parts of the disk to the commands that Claude Code runs in its sandbox. Developers keep re-opening those folders in their own settings files. She wants to be the only one who opens paths, while still letting developers block extra ones.

`sandbox.filesystem.allowManagedReadPathsOnly` gives her that split. It is a Boolean that belongs only in managed settings, the ones an organization deploys, and it defaults to `false`, which lets `allowRead` entries from other settings files merge in.

```json
{
  "sandbox": {
    "filesystem": {
      "allowManagedReadPathsOnly": true
    }
  }
}
```

With `true`, Claude Code honors only the managed `allowRead` entries, the ones that re-open reading. It still merges `denyRead` entries, which block reading, from every settings scope the session loads, so developers can tighten access but can't widen it through `allowRead`.